**Running cma-dispatcher without claim, warm-pool or TokenReview permissions**

Access to `sandboxclaims`, `sandboxwarmpools` and Kubernetes TokenReview serves only one of the two ways in which Anthropic's `cma-dispatcher` gives CMA sessions their sandbox pods: the claim path, `-claim-mode sandbox_claim`. The other way uses none of the three, since it makes Sandboxes itself and identifies pods by a nonce. The mode that goes without these permissions is the direct path, `-claim-mode direct`, which the GKE add-on requires.